**System prompts on Amazon Bedrock cannot be empty**

A system prompt, the role text sent to Claude through the `system` parameter of the Amazon Bedrock `converse` call, cannot be an empty string. It must contain at least one character. When there is no role to assign, Python code can leave the parameter out of the request. The check below adds it only if the `system` variable has content:

```python
if system:
    params["system"] = [{"text": system}]
```